**Someone added Claude to a channel, then a script changed a setting**

A person adds Claude to a Slack channel, which sets it up with no Claude Tag settings, and nobody stores a setting or attaches a Bundle. A request to the Claude Tag API (beta, Claude Enterprise only) then changes a setting. The resulting `ccr_agent_updated` Activity Feed event marks that earlier state with `is_virtual` in `updated_fields`, a name that matches no setting. Setup without settings by Claude's first use or by the API qualifies too. So does a workspace in which Claude was never used, except one that was set up by connecting its Enterprise Grid.